Oksana's notes on which teams need which apps are scattered across chat threads, and her meeting with the company's risk owner is tomorrow. Last time he sent her away because she could not say who wanted what or why.

For a Claude Enterprise rollout, the plan for connectors (the links that give Claude access to other applications) fits in a three-column table:

| Connector | Who gets it | Depth |
|---|---|---|
| Wiki | Every group | Read-only |
| Ticket tracker | Engineering | Read-write |

The risk owner needs to see every row with write access. For the tracker row, Oksana brings the workflow that needs it (filing tickets), the group that carries it (Engineering), and the read-versus-write risk framing. Read access lets Claude see a system and is the lower risk. Write access lets Claude, acting as the member, change or overwrite information in it.